Copy.ai, a go-to-market AI platform for tasks such as content creation, incorporated Anthropic's Claude 3 model family across most of its generative AI products. According to Anthropic's case study, the models were used especially to transform unstructured information into polished, on-brand content for marketers. The Claude 3 family that Copy.ai was using consisted of the Opus, Sonnet and Haiku models.